A prospect emails Devon, a new account executive at a software company, with a question about how the product is deployed. He suspects that someone on the team has already written a good reply, and he would rather reuse that wording than improvise his own.

His company uses Loopio, an RFP and proposal response platform, so the Loopio plugin for Claude fits his problem. Loopio's Claude Marketplace listing calls this capability "Effortless Evaluations" and describes it this way: "Easily find approved answers using content your team already trusts." The aim, in the listing's words, is to "Deploy the knowledge to your team's hands." Among the plugin's tools is `search_library_entries`. With an active Loopio subscription and the plugin added to Claude, Devon can look for the approved answer there.